A tax-form walkthrough tool reloads a big instruction booklet into the prompt cache whenever a user starts a session. The team is choosing a model and wants the price of that storing step, known as a cache write, for both cache durations.

Rates per million tokens:

| Claude models | 5-minute write | 1-hour write |
| --- | --- | --- |
| Sonnet 5.6, 5.5, 5 | $2.50 | $4 |
| Sonnet 4.6, 4.5, 4 | $3.75 | $6 |
| Opus 5.6, 5.5 | $5 | $8 |
| Opus 5, 4.8, 4.7, 4.6, 4.5 | $6.25 | $10 |
| Fable 5.2, Mythos 5.2 | $10 | $16 |
| Fable 5.1, Mythos 5.1, Fable 5, Mythos 5 | $12.50 | $20 |
| Opus 4.1, Opus 4 | $18.75 | $30 |

A 200,000-token booklet costs $0.50 to write to the 5-minute cache on Claude Sonnet 5.6 and $1 on Claude Opus 5.5. Mythos models are limited availability; Opus 4.1, Opus 4, Sonnet 4.5 and Sonnet 4 are retired.